Every spring a food-truck operator applies for pitches at dozens of street markets, each with its own PDF application. The developer wants Claude to complete them and needs a dependable order of operations.

Anthropic's example PDF form filling workflow is a model for this. It is written for an Agent Skill with code, meaning a folder with `SKILL.md` instructions plus scripts that Claude runs. It has five steps:

1. Analyze the form with `python scripts/analyze_form.py input.pdf`, which extracts the form fields and their locations into `fields.json`.
2. Edit `fields.json` to add a value for each field.
3. Validate the mapping with `python scripts/validate_fields.py fields.json`.
4. Fill the form with `python scripts/fill_form.py input.pdf fields.json output.pdf`.
5. Verify the result with `python scripts/verify_output.py output.pdf`.

Any errors reported at step 3 must be fixed before step 4 fills the form. If step 5 fails, the workflow returns to step 2.